A developer switching styles in Claude Code might wonder whether Claude loses its standard software engineering instructions, the ones that make up the Default style. With the built-in output styles it does not. Those instructions stay in place and the selected style contributes additional ones. This holds for all four non-default built-in choices: Concise, Explanatory, Learning, and Proactive.